Free wins and tradeoffs are the two classes of cost lever for Claude API spend, and they are worked in that order. The free wins are prompt caching, input-token hygiene, loop hygiene, output-token hygiene and batch processing, all of which reduce what a task costs while leaving output quality unchanged. The tradeoffs are budgets, effort, model choice and multi-model architectures, which give up accuracy to save money. Free wins are applied first. Tradeoffs wait until last, since each one alters what the model can do and pushing one too far loses quality.